**Q: On Microsoft Foundry, do I pass my key as `Authorization: Bearer` to delete a skill, like on Anthropic's API?**

The Microsoft Foundry request uses a different header: the key goes in `api-key`. Here is the call to the beta Delete Skill endpoint:

```bash
curl https://$ANTHROPIC_FOUNDRY_RESOURCE.services.ai.azure.com/anthropic/v1/skills/$SKILL_ID \
    -X DELETE \
    -H 'anthropic-version: 2026-10-21' \
    -H "api-key: $ANTHROPIC_FOUNDRY_API_KEY"
```

Your Foundry resource name is the first part of the hostname, ahead of `.services.ai.azure.com`. The path begins with `/anthropic` and continues with `/v1/skills/` and the skill's ID. Set `ANTHROPIC_FOUNDRY_RESOURCE`, `SKILL_ID` and `ANTHROPIC_FOUNDRY_API_KEY` before running the command.